**Q: What do I need before starting the Claude Academy course "Introduction to Claude Cowork"? I'm on the free plan.**

You will need a paid Claude plan for this course: Pro, Max, Team, or Enterprise. The second requirement is the Claude desktop app, which applies to the lessons that work on folders on your computer. Claude Cowork, the subject of the course, is Claude working directly with your files, folders, and apps, and those local-folder lessons are where the desktop app comes in. Before you begin, move to one of the four paid plans and have the desktop app ready for those lessons. The course also expects comfort with everyday desktop apps.